**Who registers the app, and with what details?**

*My teammate has to do the Console half of App Attest for our Claude integration. What should I hand her?*

First confirm she holds the admin role in your Claude Console organization, which the setup requires. To enable App Attest for Claude for Foundation Models (the beta Swift package for the OS 27 betas), she opens `platform.claude.com/keys/app-integrations` and clicks **Create app integration**. Give her four things:

- a name for the integration
- the workspace to bill for the app's usage
- your Apple Developer Team ID
- at least one bundle ID, with a maximum of 32

Settle on the workspace beforehand. An integration belongs to one workspace, and that can't be changed afterward. App Attest also won't work in a workspace where Anthropic Human Review is turned off.